**`gateway_api_format: bedrock` or `vertex` and model discovery in Claude for M365**

With `gateway_api_format: bedrock` or `gateway_api_format: vertex`, the Claude for M365 Office add-in sends test requests through the LLM gateway to its built-in models. If none of those built-in models responds, the add-in fails to find Claude models, and sign-in usually stops at the "Enter model name" screen. Confirm with the IT team that the gateway routes to a region or project where Claude models are enabled.